**Worked example: renaming and tagging a Workspace on the Claude API**

An administrator wants to give a Workspace a new name, an Anthropic Console color and two tags. The Claude API's beta Update Workspace endpoint does this with a POST to `/v1/organizations/workspaces/{workspace_id}`:

```bash
curl https://api.anthropic.com/v1/organizations/workspaces/$WORKSPACE_ID \
    -H 'Content-Type: application/json' \
    -H 'anthropic-version: 2026-10-21' \
    -H "Authorization: Bearer $ANTHROPIC_API_KEY" \
    -d '{
          "display_color": "#6C5BB9",
          "name": "Workspace Name",
          "tags": {"env": "prod", "team": "platform"}
        }'
```

Anthropic's own example request carries two more body fields: `external_key_id`, an `ekey_` ID for a customer-managed encryption key configuration, and `user_profile_id`, a `uprof_` ID. They are omitted here on purpose, since neither can be replaced or removed after it is set.

A successful call returns HTTP 200 with a `BetaWorkspace` object. In the example response, `id` begins with `wrkspc_` and `type` is `"workspace"`. The other top-level fields are `name`, `created_at`, `archived_at`, `compartment_id`, `data_residency`, `display_color`, `external_key_id`, `tags`, `user_profile_id` and `inference_data_privacy`.

Two of those fields are nested. The example's `data_residency` holds `allowed_inference_geos` set to `"unrestricted"`, `default_inference_geo` set to `"global"` and `workspace_geo` set to `"us"`. Its `inference_data_privacy` holds three objects named `human_review`, `safeguards_storage` and `transcripts_storage`, and each one has a `type` field.

When the call fails for a reason specific to this endpoint, the code that identifies the reason is at `error.details.error_code` in the response body. The endpoint can also return the general HTTP errors that any Claude API method can return, so a script should expect both kinds.